**Capping an entire organization's monthly Claude spending**

An organization that wants a single monthly ceiling on spending should know the consequence of hitting it: Claude stops for every user. Warning signs appear in log events, which report when that ceiling or a group's shared budget is close to exhausted. This control is the organization-wide monthly spend limit, which Claude Code 2.1.361 added to the Claude apps gateway on January 6, 2027.